Porting code for the Claude Managed Agents beta on Amazon Bedrock between SDK languages changes how deep each resource sits on the client. C# and PHP place agents, sessions and memory stores directly under beta: `client.Beta.Agents`, `client.Beta.Sessions` and `client.Beta.MemoryStores` in C#, and `$client->beta->agents`, `$client->beta->sessions` and `$client->beta->memoryStores` in PHP. Go and Java insert a Bedrock level. Go has `client.Beta.Bedrock.Agents`, `client.Beta.Bedrock.Sessions` and `client.Beta.Bedrock.MemoryStores`, while Java has `client.beta().bedrock().agents()`, `client.beta().bedrock().sessions()` and `client.beta().bedrock().memoryStores()`.